**Q: We have brand guidelines written down, but people still check every piece of copy by hand. I'm guessing that's a 3 or 4 on Anthropic's retail AI matrix?**

Your guess is correct. Under brand and content governance, the readiness matrix in Anthropic's Enterprise AI Transformation Guide for Retail assigns 3-4 points ("Growing capability") when guidelines exist and review processes are manual. Below that, 1-2 points ("Building foundation") go to retailers with no style guides and an inconsistent voice. A score of 5-6 ("Transformation ready") describes automated brand compliance and AI trained on the brand's voice.